"Which workspaces does our build bot belong to?" asks a release manager at a game studio. Noor, the developer she asks, knows the bot's service account ID and also needs to move it from an old project's workspace to a new one.

The Anthropic Rust SDK handles a service account's workspaces at `client.organization().service_accounts().workspaces()`. Noor answers the question with `list(WorkspaceListParams)`, which sends `GET /v1/organizations/service_accounts/{service_account_id}/workspaces` and returns `Page<ServiceAccountWorkspaceMember>` once awaited. She then calls `add(WorkspaceAddParams)` for the new workspace. It sends `POST` to the same path and returns a `ServiceAccountWorkspaceMember`. Finally, `remove(WorkspaceRemoveParams)` takes the account out of the old workspace by sending `DELETE /v1/organizations/service_accounts/{service_account_id}/workspaces/{workspace_id}`, and it returns `WorkspaceRemoveResponse`.